If a member's own per-user limit was raised automatically, the Claude API reports when the raise expires (`expires_at`, an RFC 3339 datetime like `"2019-12-27T18:11:19.117Z"`), what the revert does (`reverts_to`, such as `{"amount": "50000", "type": "amount"}`) and which increase request set the limit (`spend_limit_increase_request_id`). Anthropic reverts the amount some time after expiry, so the timestamp may already have passed. These three fields form the `auto_raise` object, which is `null` in every other case. It appears in List Effective Spend Limits, `GET /v1/organizations/spend_limits/effective`, available to Claude Enterprise organizations but not Claude Console ones.